The Anthropic Python SDK's `client.messages.stream(...)` helper is the recommended way to stream Claude API responses. While events arrive, it accumulates state, and it exposes two accessors on the stream object. `text_stream` yields the reply's text incrementally, and `get_final_message()` returns the message accumulated from the stream.

```python
with client.messages.stream(
    model="claude-opus-5-6",
    max_tokens=64000,
    messages=[{"role": "user", "content": "Describe a tide pool"}]
) as stream:
    for text in stream.text_stream:
        print(text, end="", flush=True)
    message = stream.get_final_message()
```

Here `client` is an already created SDK client.